The `page` cursor on List Slack Workspaces, the Claude API's beta Claude Tag endpoint at `GET /v1/organizations/claude_tag/slack_workspaces`, is tied to one other parameter. It resumes only a request with the same `include_inherited` value, the option that makes each workspace's `settings` hold what applies in it. A cursor from a listing made with `include_inherited=true`, for example, continues only another request made with `include_inherited=true`.